**Q: Should it be `fetch_okta_token` or `fetch_okta_token()` when I set up federated credentials in the Anthropic Python SDK?**

Without parentheses: you hand over the function itself. `fetch_okta_token` here is your no-argument function that returns an Okta access token as a string. For Workload Identity Federation (WIF), import `WorkloadIdentityCredentials` from `anthropic`, give it the provider plus the rule, organization, service account and workspace IDs, and pass it as `credentials=`. Requests then work as usual.

```python
import os
import anthropic
from anthropic import WorkloadIdentityCredentials

client = anthropic.Anthropic(
    credentials=WorkloadIdentityCredentials(
        identity_token_provider=fetch_okta_token,
        federation_rule_id=os.environ["ANTHROPIC_FEDERATION_RULE_ID"],
        organization_id=os.environ["ANTHROPIC_ORGANIZATION_ID"],
        service_account_id=os.environ["ANTHROPIC_SERVICE_ACCOUNT_ID"],
        workspace_id=os.environ.get("ANTHROPIC_WORKSPACE_ID"),
    ),
)

message = client.messages.create(
    model="claude-opus-5-6",
    max_tokens=1024,
    messages=[{"role": "user", "content": "Hello, Claude"}],
)
```